Say your customer-managed encryption key (CMEK) on Claude Platform on AWS is attached to two workspaces and you are editing its KMS key policy to allow a third. The two existing workspaces stay listed alongside the new one, because no workspace with the key already attached may be left out. This applies to each list in the policy, whether compartment IDs under `StringEquals` or full workspace ARNs under `aws:SourceArn`.